A plugin stored under the user's home folder can go missing from a Claude Agent SDK session if its path was written with the `~` shorthand. The SDK performs no tilde expansion on plugin paths, and when a path doesn't exist it skips the plugin and lets the session carry on. Supplying the complete path fixes this, either as an absolute string like `/home/user/plugins/my-plugin` or, in TypeScript, built from `os.homedir()`:

```typescript
import * as os from "node:os";
import * as path from "node:path";

plugins: [
  { type: "local", path: path.join(os.homedir(), "plugins", "my-plugin") }
];
```